**Q: Can the Claude Compliance API block a prompt before it reaches the model?**

No, blocking is the job of inference hooks. They act inline: your organization's AI security server receives each governed prompt before inference and can deny it in real time. The Compliance API works after the fact, retrieving records of what has already happened. In exchange, it returns richer data than inference hooks do, such as organization settings and full non-text files. Use inference hooks when your server has to make a decision while the prompt is pending, and use the Compliance API when you need the fuller record afterward.